**`slack_grid_channel` under `sources.model` and `sources.reply_mode`**

`sources.model.slack_grid_channel` and `sources.reply_mode.slack_grid_channel` are settings-level members of the `anthropic_beta_claude_tag_slack_workspace` data source in the public-beta Anthropic Terraform provider. Each holds a read-only `slack` attribute, documented as "Slack's own identifiers for the channel under that other workspace." It contains two read-only Strings. `channel_id` is Slack's identifier for the channel, starting with `C` or `G`, for example `C0456EFGH`. `workspace_id` is Slack's identifier for the workspace the channel is in, starting with `T`, for example `T0123ABCD`.

```
sources.model.slack_grid_channel.slack.channel_id
sources.model.slack_grid_channel.slack.workspace_id
sources.reply_mode.slack_grid_channel.slack.channel_id
sources.reply_mode.slack_grid_channel.slack.workspace_id
```